**Q: Our pilot users still have the old `.exe` install of Claude Desktop on Windows. I assumed the installer type makes no difference to features. Can we keep it for Claude for Government?**

The installer type does change what users get. Cowork, the agentic workspace in Claude Desktop, and Advanced file analysis in Chat are available on Windows only when Claude Desktop was installed from the `.msix` package. Pilot users on the legacy `.exe` install will not have either feature. To give them both, replace that install with the `.msix`, and when you do, deploy a current version of the package. For new devices in your Claude for Government fleet, start with the `.msix` from the beginning.